Requests that start failing right after you select Opus 4.8 in Claude Code on the Anthropic API point to fast mode being on. The high-speed configuration isn't disabled by this particular switch, and it can even return if your saved preference has it on and you haven't set per-session opt-in, the option that resets it for each session. The fix is `/fast off`, which lets Opus 4.8 run at standard speed.